**Q: I believe the escalation brief from Anthropic's customer-support plugin covers what we've told the customer as well as the impact of the problem. Is that correct?**

Correct, and the template in the plugin's customer-escalation skill keeps the two in separate sections. Customer Communication records three items: the last update to the customer (its date and what was communicated), what the customer expects and by when, and the escalation risk, meaning whether they will escalate further if the issue isn't resolved by a given time.

The Impact section records four items: the customers affected (who and how many), the workflow impact (what they can't do), the revenue at risk if applicable, and the time in queue, which is how long this has been an issue.